**`~/.claude/themes/` in Claude Code**

`~/.claude/themes/` is the home-directory folder for Claude Code's custom color themes, each defined by a `.json` file. Claude Code reads the directory at session start and hot-reloads it when files change. The themes it contains are listed in `/theme`, the command that can also create a theme in a session.